**The default workspace of a Claude Platform OAuth app**

The default workspace of an app in Claude Platform OAuth (beta) is where the access tokens of its `billing:attribution` connections run. Those connections let the app bill customers for Claude API requests. In the API, the setting appears as `connection_token_workspace_id`. Its status affects live credentials: once the workspace that a connection's tokens run in is archived, those tokens are revoked, and the current access token isn't spared.